**A 10,000-character argument for a Claude Code slash command**

Ten thousand repeated `a` characters make the long-input test for a Claude Code slash command, written here with `/cmd` in place of the real command name:

```bash
> /cmd $(python -c "print('a' * 10000)")
```

Path handling gets its own four inputs: `./file`, `../file`, `~/file` and `"/path with spaces/file"`. Both the long argument and the four paths are suggested by `testing-strategies.md`, which belongs to the command-development skill of the plugin-dev plugin in the GitHub repository anthropics/claude-plugins-official.